A freelance developer has cloned a sample trip-planning chat app, filled in her keys and run the setup script. It stops almost at once with "not found" errors, before anything is created.

She is working with the road trip planner quickstart (`managed-agents/roadtrip-planner` in anthropics/claude-quickstarts), a Next.js chat built on a Claude Managed Agents session. Its provisioning step is:

```bash
npm install
./agents/setup.sh
```

Setup creates an environment, a vault and two agents. When it gets a 404 on `/v1/environments` or `/v1/vaults`, the quickstart's debugging table gives one cause: her organization is not enrolled in Managed Agents. The remedy is at the account level. She can request Managed Agents access for the org, or switch to another org, and then run `./agents/setup.sh` again.